Stale documents get found when a conflict between a file and a person is pointed out. During setup of Claude for Manufacturing, the user's answer is the one recorded, and Claude is instructed to mention the disagreement a single time along with the file's name. A related caution covers thin evidence: a tight tolerance stated on one quote does not demonstrate a capability, so plant vocabulary and capabilities require two consistent sources or a question to the user. Both rules are document intake guardrails in the plugin's `onboarding` skill.